**My Python script calls `client.messages.create()` and I never picked an API version anywhere. So are my requests unversioned, or do they just get whatever is newest?**

Neither. Each request to the Claude API uses an API version, including the ones your script sends. With the Anthropic Python SDK, the version is determined by the package you installed: requests use the API version that was current at the time your SDK's major version came out. The major version is the first number in the release, such as the 2 in 2.0.0.

As a result, your script doesn't drift onto a newer API version when one appears. To see which SDK release, and so which major version, your script is running, use:

```python
import anthropic

print(anthropic.__version__)
```